**Q: Before I add an output format to my long-running requests, does that change how resuming behaves?**

It can. Resumable Messages (beta on the Claude API, enabled with the `resumption-2026-10-08` header and `"resumption": {"type": "enabled"}`) pause a turn and return a resumption token, but not every request can pause everywhere. Some requests, such as those with an output format or a strict tool, pause at fewer points. A request of that kind can stop with no token.

Write the client for both outcomes. Resume while `stop_details.resumption` has the type `available`. Otherwise, stop and check `stop_reason`. If the stop fell inside a block, `content` leaves the block out, so keep the incomplete text in case you have to continue the turn without a token.